Between shifts, a restaurant owner named Luca is working with Claude on a proposal to open a second location. He reaches the part about staffing and worries that he'll have to type long explanations.

The first per-section step in Stage 2 of Anthropic's doc-coauthoring skill keeps that burden low. The skill is a set of document-writing instructions for Claude in the anthropics/skills GitHub repository, and its Clarifying Questions step tells Claude to announce which section is starting and then ask 5-10 specific questions about what should be included. Those questions are based on the context already shared and on that section's purpose.

The skill also has Claude tell the user that they can answer in shorthand or just indicate what's important to cover. Luca can therefore reply in a few words per question, or simply name the staffing points that matter to him.